Archiving is covered for six kinds of object in the tool list of one Claude marketplace plugin: affiliate networks, campaigns, flows, landers, offers and traffic sources. The plugin is the one for Voluum, the performance-marketing tracking and analytics platform. The matching tools are `archive_affiliate_networks`, `archive_campaigns`, `archive_flows`, `archive_landers`, `archive_offers` and `archive_traffic_sources`, and the same list carries a separate tool named `clear_integration_mappings`.